**Q: I'm new to workload identity federation. If I add GitHub Actions as a trusted provider in the Claude API, what URL and name do I give it?**

Use `https://token.actions.githubusercontent.com` as the `issuer_url`. For the `name`, the slug `github-actions` works. Send both in the body of Create Federation Issuer, `POST /v1/organizations/federation_issuers`, which registers GitHub Actions as an OIDC issuer for workload identity federation:

```json
{
  "issuer_url": "https://token.actions.githubusercontent.com",
  "name": "github-actions"
}
```

The `issuer_url` has to match the `iss` claim of incoming JWTs exactly. The `name` is your own identifier, made of lowercase letters, digits and hyphens, and it must be unique in your organization, since a duplicate returns 409. The call needs an OAuth access token with the `org:admin` scope, and Admin API keys are not accepted.